**Q: Aren't Claude skills just text instructions? I don't see how one could be risky.**

A skill can be more than text. Skills in Claude may include third-party packages and software, or instruct Claude to install them, for Claude to use when completing a task.

The two most significant risks are:

- **Prompt injection**, in which Claude is manipulated into executing unintended actions.
- **Data exfiltration**, caused by malicious package code or by prompt-injected data leaks.

Anthropic has implemented several mitigations for these risks. You should still install skills only from trusted sources, and review a skill from a less-trusted source, including one a colleague shared, before enabling it.